# How to Review and Decide Spend Limit Increase Requests with the Claude API

A spend limit increase request asks for a spend limit to be raised. The Claude API's beta organization endpoints let a caller go through these requests and approve or deny the pending ones. The steps below follow that order.

**Step 1: List the requests.** Call the List Spend Limit Increase Requests endpoint. Results are ordered most recent first.

```
GET /v1/organizations/spend_limit_increase_requests
```

**Step 2: Consider who asked.** The submitter of a request is described by the type `BetaSpendLimitIncreaseRequestActor`. It takes one of two forms, `BetaSpendLimitUserActor` or `BetaSpendLimitScopedAPIKeyActor`, so code that handles the submitter should allow for both a user and a scoped API key.

```
BetaSpendLimitIncreaseRequestActor = BetaSpendLimitUserActor or BetaSpendLimitScopedAPIKeyActor
```

**Step 3: Approve a pending request.** To grant the increase, send a POST to the request's path with `/approve` appended, substituting the request's identifier for `{spend_limit_increase_request_id}`.

```
POST /v1/organizations/spend_limit_increase_requests/{spend_limit_increase_request_id}/approve
```

**Step 4: Or deny it.** To turn the request down instead, send a POST to the same path ending in `/deny`.

```
POST /v1/organizations/spend_limit_increase_requests/{spend_limit_increase_request_id}/deny
```

Steps 3 and 4 are alternatives for a given request. Both endpoints are defined as operating on a pending request: the Approve Spend Limit Increase Request endpoint approves one, and the Deny Spend Limit Increase Request endpoint denies one.